**Q: My understanding is that AI vendors all prohibit training on API inputs as standard, so a reviewer can take that as given. Does the claude-for-legal vendor review work that way?**

No, it takes the opposite view. According to the `vendor-ai-review` skill in Anthropic's claude-for-legal repository, vendor AI terms have historically varied widely on whether API inputs can be used to train or improve models. Some vendors permit it by default, others prohibit it, and many have changed their position over time. Because of that variation, the skill gives Claude this instruction: "Do not assume any particular vendor's current stance without reading the specific agreement in front of you." The answer for a given vendor has to come from the text of the contract under review.